Picture someone on Claude Platform who could reach all twelve of an organization's workspaces on Monday and only two after being made a developer on Tuesday. The two that remain are the workspaces where the person had been manually assigned a role. The other ten were reachable only through automatic access, which ends on demotion to user or developer. A promotion works in reverse and opens all workspaces again. The organization roles that supply this automatic access are admin and billing.